**Odd one: our desktop automation using `computer_20251124` works with Claude Fable 5.2 on Amazon Bedrock, yet the same setup gets a 400 in Microsoft Foundry. Is Foundry misconfigured?**

That split matches what Anthropic announced. With the November 9, 2026 launch of Claude Fable 5.2 and Claude Mythos 5.2, the earlier `computer_20251124` tool returned a 400 error on these models everywhere except Amazon Bedrock. Bedrock was the single exception, so Claude in Microsoft Foundry, the Claude API, Claude Platform on AWS and both Google Cloud offerings rejected the tool.

This was one of four changes from Claude Fable 5.1 that could break existing code. The fix for code coming from Claude Fable 5.1 was to move from `computer_20251124` to the computer use toolset.